A categorical field should hold one of a few set values, as in this fragment of Claude's analysis of a customer complaint:

```json
"sentiment": "negative"
```

The prompt behind it described the key as `"sentiment" (positive/negative/neutral)`. It handled other shapes the same way, writing `"key_issues" (list)` for a list and `"action_items" (list of dicts with "team" and "task")` for nested objects. Describing every key inline like this is a prompt-only way to specify a JSON format. Structured outputs is the better Claude Platform choice for schema-bound JSON that needs no added flexibility.